**The Delete folder button for archived SSH sessions**

Delete folder is a button that Claude Desktop v19.39161.1 (2026-12-17) added to archived SSH sessions. It appeared on third-party (3P) installs that don't use the Admin Console. Pressing it led to a confirmation first. Once the person confirmed, the SSH host's `WorktreeRemove` hook deleted the folder that the host's `WorktreeCreate` hook had made. The deletion covered everything inside that folder.